**Q: I pay for a Claude plan. If I sign in to a third-party app with Claude, does the app run on my plan? I thought that's what linked billing was.**

These are two different things. Sign in with Claude, which is in beta, does one job: it tells the app who you are. The app can't use Claude on your behalf, draw on your plan, or charge you through Claude. Whatever it charges, it bills you for separately.

Linked billing is another feature. It lets an administrator pay for an app's Claude usage from a Claude Console organization. Clicking "Sign in with Claude" or "Continue with Claude" only establishes your identity and isn't linked billing.